**A colleague remembers writing three paragraphs, and the screen shows none**

The lead developer of an aquarium-supply storefront is about to remove last spring's security sign-off in claude.ai. Her colleague insists that he typed a long explanation with it, yet nothing appears, and their organization's data-handling settings have changed since spring.

That sign-off is an attestation on the Security posture page, a record of how the organization stands on a security control. Some data-handling settings stop an organization from saving comments, the written answers kept with attestations. An attestation made before such settings applied might carry a hidden comment. Clearing the attestation deletes that comment, and attesting again can delete it if the save is not refused.

Since she might need his explanation, she should contact the organization's Anthropic account team first, before either clearing or attesting again.